The custom blocked prompt message that an organization sets for Inference hooks also appears when a file check (beta, Claude Enterprise) ends in a deny. The member on claude.ai usually sees the AI security server's `deny_reason` first and the custom message after it. Display isn't guaranteed: some screens and older versions of the apps can show a general error or no text. A refused file isn't sent, and the member might need to remove it before the typed message can go out.